Suppose you want file tools, hooks, and MCP servers in Claude Code confined along with shell commands, all under one OS boundary. Claude Code's per-command Bash sandbox is too narrow for that goal, since those components run outside it. The fix is to isolate the whole Claude Code process. You can do so with a custom container, with the dev container, or with the sandbox runtime (the `@anthropic-ai/sandbox-runtime` package, in beta as a research preview).